Add a client code to a call history and Add a client code to a call log are two Zoom Phone API endpoints that share their granular OAuth scopes. Although both names begin with "Add", the scopes reference in the Zoom plugin (a partner-built Claude plugin in anthropics/knowledge-work-plugins) lists an update scope for them: `phone:update:call_log:admin` or `phone:update:call_log:master`.